`monthly_limit_usd_cents`, on the `claude_code_review_repository_updated` activity in the Compliance API feed, is the repository's monthly Claude Code Review spend limit after the change, expressed in US cents. Its counterpart `previous_monthly_limit_usd_cents` holds the limit before the change and is absent when none was set. If the repository has no limit of its own, `monthly_limit_usd_cents` is absent, and the organization's default applies if one is set. That default is `repo_monthly_limit_usd_cents` on the `claude_code_review_config_updated` activity.